Orla's consent screen appears when a user connects the Orla bookkeeping service to Claude, and it sets the reach of the connection. On it the user ticks which spaces the connection may see. The screen also shows the two hosts that were actually verified, according to Orla's listing: the one the request came from, and the one the user's browser will be sent to.